**Deploying a token-printing executable for Claude Desktop on 3P**

Two steps put a credential helper (your program that prints an inference token) into service. First, copy the executable to each device, choosing a folder that nobody except administrators can modify. Second, tell Claude Desktop on 3P where it lives by giving the full path, such as `/opt/corp/bin/corp-cred-helper`. The configuration key that holds this path is `inferenceCredentialHelper`.